**Q: Which exception do I catch when the Claude SDK helpers receive truncated JSON from a schema enforcement failure? We have services in both Python and TypeScript.**

Catch `pydantic.ValidationError` in Python and `AnthropicError` in TypeScript. On models later than Claude 5.5, structured output that doesn't match your schema can stop with `schema_enforcement_failed`. If the JSON is cut short at that stop, `client.messages.parse()` raises the error, and so does a stream helper with an output format. A tool runner with an output format can raise the same one.

The error doesn't name the stop reason, so it won't tell you why the response ended. If you need that, call `client.messages.create()` and check the stop reason before you parse. Neither SDK retries the request at this stop reason.